Claude can read appointment slots on a veterinary clinic chain's scheduling service, but the rule that opened the service doesn't cover booking, which needs a `POST`. The developer had supplied nothing except the hostname.

That rule is an allow entry, one of a Bundle's domain entries in the Claude Tag API, a beta for Claude Enterprise organizations only. When an allow entry is added with only `hosts` in `match`, the omitted fields get narrow defaults: port `443`, and the methods `GET`, `HEAD` and `OPTIONS`. Paths default to every path. `POST`, `PUT`, `PATCH` and `DELETE` are not included.

Name the extra methods explicitly:

```json
{
  "match": {
    "hosts": ["booking.example.com"],
    "methods": ["GET", "HEAD", "OPTIONS", "POST"]
  },
  "action": {"type": "allow"}
}
```

Sending `"methods": null` instead makes the entry match every method.